**Only thinking, or nothing: output of the forced mismatch test**

Passing a deliberate schema mismatch test doesn't prove that your code copes with partial JSON or with strict tool calls, because the test response never contains them. Streamed or not, its `content` is empty or limited to thinking, and you pay for the request as usual. This describes the Claude API test that sends `{"type": "object", "properties": {"next": {"$ref": "#"}}, "required": ["next"], "additionalProperties": false}`, a recursive schema reserved for testing, to obtain `schema_enforcement_failed` from a model later than Claude 5.5.